Ines writes a mod for Claude Code that announces aloud when a long job ends. Two things bothered her. She added all of her hooks up front, even one that mattered only after a long job had begun. And half of her team uses Windows, where the mod's speech call had no support.

Claude Code 2.1.359, from January 5, 2027, changed both points for mods. First, it added support for mods calling `on()` from any hook, so a mod can add a hook only once it is needed. Ines can call `on()` inside the hook that notices the job starting, and add her follow-up hook at that moment. Second, the release added Windows support to `$.audio.speak` in mods, so her spoken announcement can now serve the teammates who work on Windows.